A lot of special-purpose bots have been taken over by a single tool that lives in Slack, is multiplayer and is proactive, Boris Cherny told Ramp's engineering leaders in Anthropic's Office Hours series. Cherny, who created Claude Code at Anthropic, had just heard about Ramp's internal agents and replied that Anthropic has similar tools internally. He likened the Slack tool to Inspect, the background agent Ramp built, calling the two pretty similar. The tool he meant is Claude Tag.